**`mcp_server_name` on `AgentMcpToolUse` (Managed Agents, Rust)**

`mcp_server_name` is a field of the `AgentMcpToolUse` event in the Rust SDK's beta API for Claude Managed Agents. It gives the MCP server of the tool being called and sits alongside `id`, `name` and `input`. Joining it with `name` produces a label such as server/tool for an approval check. In this example `approve` is your own function, which takes a tool name and a `serde_json::Value` input.

```rust
use anthropic::types::beta::sessions::events::BetaManagedAgentsStreamSessionEvents as Event;

if let Event::AgentMcpToolUse(call) = event {
    let name = format!("{}/{}", call.mcp_server_name, call.name);
    let allowed = approve(&name, &call.input);
}
```